Jonas wants a piece of his own code to run each time a message passes through his tutoring agent, and he needs to know what arguments that code receives. The Claude Agent SDK for Python calls this a hook: a function that the SDK invokes on lifecycle events. A hook is async and takes three parameters.

```python
from claude_agent_sdk.types import HookContext, HookInput, HookJSONOutput

async def my_hook(
    input_data: HookInput, tool_use_id: str | None, context: HookContext
) -> HookJSONOutput:
    return {
        "hookSpecificOutput": {
            "hookEventName": "UserPromptSubmit",
            "additionalContext": "The student is on lesson 4",
        }
    }
```

The parameters, in order, are `input_data` of type `HookInput`, `tool_use_id`, which is a string or `None`, and `context` of type `HookContext`. The return type is `HookJSONOutput`. All three types are imported from `claude_agent_sdk.types`.